**Q: I teleported a really long Claude Code cloud session to my terminal and the early part of the conversation is missing! Is it gone for good?**

The messages still exist in the cloud session. Claude Code automatically compacts long sessions, meaning it summarizes earlier messages. If that happened before you ran `claude --teleport`, the summarized messages aren't copied to your terminal, and Claude continues from the summary instead.

To read the originals, open the cloud session on claude.ai or in the Claude mobile app and scroll up. That is the place to look when you need the exact wording of something from early in the session, since your terminal's copy has only the summary for that part.